**Time buckets in the Messages Usage API**

A time bucket is a fixed interval containing aggregated usage, and it is the unit in which the Messages Usage API, part of the Usage & Cost Admin API, reports Claude API token consumption. For daily buckets (`bucket_width` of `"1d"`), the Claude Cookbook's Python code snaps timestamps to the start of the UTC day so that they align with bucket boundaries:

```python
from datetime import datetime, time

end_time = datetime.combine(datetime.utcnow(), time.min)
```